**Newline preservation in tool call parameters**

Newline preservation is a behavior of Claude 4.5 and later models, Claude Haiku 5.5 included: when a string parameter in a tool call ends with a newline, the newline stays. Handlers written for Claude Haiku 3.5 or Claude Haiku 3 that test such strings for exact equality must allow for it. One way in Python, where `value` is the string parameter received:

```python
if value.rstrip("\n") == "done":
    ...
```